For images on a design canvas, Claude has three tools from one Claude marketplace plugin: `fetch_image_content`, `fetch_image_description` and `prepare_image_upload`. Actions are covered by a pair, `list_actions` and `execute_action`. These five names are among the 24 tools listed for the Wonder plugin, which lets Claude inspect, create and edit designs on a canvas where each design is real code.